Registry items, inventory, templates, notebook text, notebook attachments, experimental results, and study data in Benchling can all be searched from Claude. The search reaches across the customer's whole Benchling environment, but what comes back is limited by the permissions configured in Benchling, which keeps each person to the data intended for them. Claude gets this reach through the Benchling integration, also called the Benchling connector.